**The `cli` key in a gateway policy**

`cli` is one of the keys under which a Claude apps gateway policy in `gateway.yaml` carries Claude Code settings, alongside `code` and `settings`. What you place under `cli`, such as an `env` entry for `CLAUDE_STREAM_IDLE_TIMEOUT_MS`, covers terminal sessions, IDE extension sessions, and Agent SDK sessions. Claude Desktop's Code tab is a separate question, decided by the choice between the `cli` and `code` keys.